The destroy step for an `anthropic_beta_claude_tag_slack_channel` resource finishes a Claude Tag channel removal in Terraform, after an earlier apply has turned deletion protection off. It has four parts, in this order:

1. Check the channel in claude.ai.
2. Export any transcripts that you must keep.
3. Delete the resource block.
4. Run `terraform apply` again.

Once the fourth part completes, the Slack channel is removed from Claude Tag for good. Anthropic's Terraform provider does this through the Claude Tag API, a beta limited to Claude Enterprise organizations.